A pastry chef works at two of a restaurant group's five sites, and each site is a linked organization with its own activity panel. Her morning login shows up on two panels, while a login policy change shows up on all five. The developer suspects a routing bug.

This matches how the Compliance API Activity Feed distributes copies of activities recorded for the parent organization. A sign-in or sign-out is copied to the member's organizations, which for the chef means two. A failed sign-in (`sso_login_failed`, `magic_link_login_failed`) is copied to the organizations of the member with that email address. A security setting change such as `org_sso_toggled` is copied to every organization that the setting applies to.

One exception affects setting changes. When the change was made from one organization's settings page, that organization has the original activity and not a copy.